Claude Platform is where the single-profile path for Enterprise Frontier Safeguards (EFS) applies, meaning the setup in which one user profile covers your whole application. Cloud platforms are handled differently. There, the first move is to ask your account team, and that conversation comes before you create any user profiles. Claude Platform on AWS counts as a cloud platform for this rule, even though its name begins with "Claude Platform".